An engineering director at a logistics company is about to give forty developers an AI coding agent. Her rollout plan keeps the old schedule, in which the security team looks at the code in the last week before release, and she wonders whether that still works. Anthropic's guide "Scaling agentic coding across your organization" addresses this in its chapter "Security first: protecting your codebase." The guide says security considerations aren't optional and calls them foundational to successful agentic coding adoption. It draws a contrast with traditional development, where security reviews happen at the end: agentic tools, according to the guide, "require security-by-design thinking from day one." For the director, following that advice means moving security out of the final week and into the first day of the rollout, so that it shapes how the tools are set up and used.